Dana, a paralegal, tends to write to Claude the way she drafts contracts. Her last prompt ran to one long sentence with nested clauses, and the thing she actually wanted was buried near the end. Claude's answer addressed a side point instead.

When writing a prompt for Claude, the request should be explained simply and clearly. Dana can state the ask in plain words and put it where it can't be missed: "Summarize the attached lease terms in five bullet points for a client who has never rented commercial space." Supporting details can follow in short, ordinary sentences. A simple statement of the task is one of Anthropic's core principles for getting a helpful answer, because Claude performs best when the instructions it receives are clear and specific.